`Environments.Archive` and `Environments.Delete`, both under `client.Beta` in the Anthropic Go SDK, are the two ways to retire a Claude Managed Agents (beta) environment, the object that sessions point to through `EnvironmentID`. Archiving leaves the environment read-only and lets its existing sessions continue. Deleting comes with a precondition: no session may reference the environment.

```go
// Read-only afterwards; existing sessions continue
_, err := client.Beta.Environments.Archive(ctx, environment.ID, anthropic.BetaEnvironmentArchiveParams{})
if err != nil {
    panic(err)
}

// Only if no sessions reference the environment
_, err = client.Beta.Environments.Delete(ctx, environment.ID, anthropic.BetaEnvironmentDeleteParams{})
if err != nil {
    panic(err)
}
```